# Where cost enters a Claude API design

Spending on Claude depends on several early choices, and the Claude API has endpoints that support some of them.

The first choice is the route. Claude is offered through the first-party Claude API and through cloud platforms, and pricing preferences are one of four factors in picking between them. The other three are infrastructure, feature availability and compliance requirements. The route also settles the credentials, since a cloud platform authenticates requests with its own. The endpoints below belong to the first-party API at `https://api.anthropic.com`.

The second choice is the model. A call to the Models API, `GET /v1/models`, returns the available Claude models and their details, so an application can see what is on offer.

The third is the size of each request. A token is the unit in which a message is measured, and the Token Counting API reports how many a message contains before it is sent. Its endpoint is `POST /v1/messages/count_tokens`, and its purpose is managing both costs and rate limits. A support tool might count a long pasted log first and trim it before sending.

The last is timing. A conversation with a person waiting goes to the Messages API at `POST /v1/messages`, which sends messages to Claude for conversational interactions. A large pile of requests that can finish later goes to the Message Batches API at `POST /v1/messages/batches`. Batches are processed asynchronously and carry a 50 percent cost reduction, so the same support tool could answer live chats through Messages and label archived tickets through a batch.